Steering a Claude Managed Agents session means picking an event type for the job. To talk to the agent, send `user.message`. To cut in while it works, send `user.interrupt`. A tool call waiting on approval needs `user.tool_confirmation`, while a custom tool call waiting on its output needs `user.custom_tool_result`. Graded iteration against a rubric begins with `user.define_outcome`. Extra privileged context for the current and later turns goes in `system.message`, on primary models that support it. All six are posted to `/v1/sessions/{id}/events`.